**Is there a separate endpoint or callback for handing Claude the output of a slow tool later on? I'm using async tools on the Claude API.**

You use the same `messages` you already send. An async call is a custom tool call whose first result had `"status": "running"`. Any result that you send for it afterward is a late result: a `tool_result` block with the earlier call's `tool_use_id`, added to your next `user` message. A final result needs no `status`.

Here Claude called the wait tool (`toolu_02`), so the message answers that call and also delivers the final result for `toolu_01`:

```json
{
  "role": "user",
  "content": [
    { "type": "tool_result", "tool_use_id": "toolu_02", "content": "A result arrived." },
    {
      "type": "tool_result",
      "tool_use_id": "toolu_01",
      "content": "227 passed, 1 failed: test_login"
    }
  ]
}
```

This needs a model that supports async tools and the wait tool in `tools`.